An infrastructure administrator is asked to deploy a container in which Claude drives a browser. The developers tell him that their code already filters every request, so he is tempted to leave outbound traffic open and publish the debugging port for convenience.

Both shortcuts are unsafe with the beta browser toolset (`browser_toolset_20260801`) in the Anthropic TypeScript SDK. Request interception in the driver, the class that controls the browser, does not see every request. The container therefore needs egress rules as a backstop, allowing only the hosts that the task needs.

The DevTools port needs a rule too. An open one gives unauthenticated, full control of the browser and bypasses `urlPolicy`, `filePolicy` and `confirm`, the checks that the SDK runs before a call reaches the driver. The only machine allowed to reach the port should be the host that runs the model loop.